# Code review: a streaming handler that misses a linked billing cutoff

This Python change streams `/v1/messages` replies billed to customers through linked billing, the Claude API beta in which a customer's linked Claude organization pays for an OAuth app's requests. `run_stream` and `notify_customer` are the team's own helpers.

```python
try:
    reply = run_stream(request)
except anthropic.PaymentRequiredError as err:
    notify_customer(err.error_code)
```

**Blocking: a cut stream bypasses this handler.** `PaymentRequiredError` is the Anthropic Python SDK's class for HTTP `402`. When `linked_organization_billing_unavailable` interrupts a streamed reply, the status has already been sent as `200`, so that class doesn't catch it. The failure comes as an `error` event, with `billing_error` in `error.type` and the code in `error.details.error_code`. The stream path needs its own check on the parsed event payload:

```python
def is_billing_cutoff(payload):
    error = payload.get("error", {})
    return (
        error.get("type") == "billing_error"
        and error.get("details", {}).get("error_code")
        == "linked_organization_billing_unavailable"
    )
```

**Use different customer messages.** A `402` with this code before the stream starts means that Anthropic can't bill the organization, with suspension as one example, so ask the customer to check their account and billing status. A mid-stream cut usually means that credit ran out, though a suspension can do it too, so ask them to buy credits or check the account. Having no credit on arrival yields `linked_organization_spend_limit_reached`. If this handler is reused for non-streamed calls, both timings appear as HTTP `402` and the message should cover both.

**Usage records.** Don't record a cut request as free by default. Nobody pays for the interrupted reply, yet the customer does pay for any step already finished, such as Claude's turn before a web search.